**Q: I invited a teammate to our Claude organization this morning and she says she got nothing. I'm not an admin. Did it fail?**

It may be waiting for an admin. On Claude Team and Enterprise plans, invites sent by regular members (member-to-member invites) follow the organization's new member approval setting, which has two options:

- **Approve one-by-one**, the default: your request goes to an admin for review, and your teammate is sent the invite only after it is approved.
- **Approve automatically**: the invite goes out right away, and she can join immediately.

If your organization has kept the default, ask an admin whether your request has been approved yet.